**Do MCP working groups vote on every decision?**

No. SEP-2149, "MCP Group Governance and Charter Template," made lazy consensus the default way Model Context Protocol (MCP) groups make decisions. It is a Process SEP created 2025-01-15 that reached Final status. Lazy consensus works through an announcement and a deadline, and blocking rights remain for substantive concerns. Voting is reserved for decisions that are contested or high-impact, so routine matters normally don't go to a vote.

Group type matters too. Working Groups produce concrete deliverables such as SEPs, implementations and code, while Interest Groups facilitate discussion and do not make binding decisions. As a Final SEP, SEP-2149 is a historical record of the design as accepted and does not reflect later changes.